A missed quarter of estimated tax appears on its own catch-up line and is kept apart from the upcoming payment. The upcoming payment is total liability minus what has already been paid, divided by the number of quarters that remain, and it is shown as a dollar amount with a due date. This is how the quarterly payment is presented by tax-season-organizer, the tax skill in Anthropic's Small Business plugin, which does not provide tax advice.